An administrator deploying Claude Enterprise has to work out how organizations and groups are arranged, which surfaces and connectors people get, how customization is handled, what caps and escalation apply to spending, and how measurement and retention work. Claude Academy gives each of those questions a name. In the same order, they are the Structure & Identity, Access, Governance, Spend and Visibility decisions, five in total.